Every input to a delivery-fleet tracker's functions is written down twice: once as a Go struct and once as a JSON block for Claude. The copies have drifted, and a renamed field was missed last week.

The Tool Runner, a beta feature of the Claude SDKs, removes the second copy by generating each tool's schema from code. In Go it reads `jsonschema` struct tags, so the struct becomes the single description of the inputs. The other languages have their own starting points: function signatures in Python, Zod schemas in TypeScript, annotated classes in Java, and `BaseTool` subclasses in Ruby.

Raw JSON Schema is still written by hand for the manual approach to tool use, for SDKs without tool runner support, and for PHP's `BetaRunnableTool`.